A comprehensive summary with the key differences between studies highlighted is what a researcher gets after asking Claude to compare studies kept in Benchling. The content of that summary comes from the user's own records. Retrieval happens first, through Benchling's agents, which Claude connects to in order to obtain the study data, and synthesis follows. Claude reaches the workspace by way of the Benchling connector.